`bedrock-mantle` and `bedrock-runtime` name the two Amazon Bedrock paths to Claude. The first, Claude in Amazon Bedrock (`bedrock-mantle`), serves the Messages API at `/anthropic/v1/messages`. The second, Claude on Amazon Bedrock (`bedrock-runtime`), is for the `InvokeModel` and `Converse` APIs and for SDK clients such as `AnthropicBedrock`. On either path, code authenticates with the platform's own credentials.